On a Monday morning, nobody at a game studio can sign in to the bug-triage agent running on self-hosted Claude Managed Agents. Over the weekend, the identity team changed its tokens to carry an `https://` issuer, intending to update the agent server later in the week ahead of an upgrade from 0.17.0.

The outage comes from the mismatch. The server compares the `iss` claim in a provider's tokens with its own `issuer_url` setting, and as long as the two differ it rejects every token from that provider. The two changes belong in one step: alter the provider's `iss` claim and the running release's `issuer_url` simultaneously. Afterward, copy that same `issuer_url` into the new release's settings. The move is needed for upgrades from 0.17.0 or earlier, because the new release won't start with an `http://` issuer.